`runTurn`, a function in the Chat SDK × Claude Managed Agents quickstart (`managed-agents/chat-sdk` in anthropics/claude-quickstarts), ends each research turn by posting a card. A research turn here means any turn in which the agent called `web_search`. The card is a Vercel Chat SDK card defined in `src/card.tsx` and written in JSX with the `@jsxImportSource chat` pragma. It carries a `LinkButton` that opens the session's trace in the Console, along with a `fallbackText` value.